**Giving Claude one set of instructions across a school or district**

A US K-12 school or district may want Claude to have instructions that cover its entire organization. Admins of a Claude for Teachers school or district organization can provide these centrally. The feature is called organization-wide instructions, and it is one of the standard Claude Enterprise admin controls included when a district sets up the organization. An admin finds it in Organization settings.